An outage still in progress should top the exceptions section, be priced as "unpriced so far" instead of zero minutes, and have its leading cause shown with a confidence level and an advisory label rather than as settled fact. It is also appended as a row in `downtime_events`. This handling of a diagnosed stoppage whose `ended_at` is null and whose diagnosis is `advisory` is what the worked example in the claude-for-manufacturing plugin's downtime record contract requires of the `daily-production-report` skill.